Moving a card between columns on a Canopy board has to be a saved change: after a page refresh, the dragged issue must keep its new status. The board on which this is checked must have the columns To Do, In Progress, In Review and Done, and a + button in the column header must let a user create an issue without leaving the board. These requirements come from the Kanban test scenario of Canopy's `BUILD_PLAN.md`, the specification of a JIRA-like app in the archived GitHub repository anthropics/riv2025-long-horizon-coding-agent-demo.